Imagine an agent on the Claude API that loads three things: a style guide only the developer can edit, a project instruction file the user wants followed, and a saved memory note the user would not expect Claude to trust. Each has a different permitted home. The style guide qualifies for a system message because the developer has sole control of it. The instruction file can be sent in a user message. The memory note, starting with its first version, goes nowhere except a `tool_result` block.